A business school student preparing for banking interviews compares three companies with similar revenue and wonders why a short deal profile would spend scarce space on who owns each one.

One answer comes from the Investment Banking / M&A reference of S&P Global's tear-sheet skill, in the GitHub repository anthropics/financial-services. It states that "Ownership structure directly affects deal complexity." According to the reference, a widely held public company, a founder-controlled company and a PE-backed company (one backed by a private equity sponsor) each require fundamentally different deal approaches.

That is the reasoning the reference gives for the tear sheet's Ownership Snapshot, a compact block with the top 3-5 institutional holders and aggregate insider ownership, plus the sponsor, acquisition year and stake for PE-backed companies. The block is included only when the tools return ownership data.